The Build Center, LG CNS's 200-engineer technology delivery organization, built an engineering orchestration layer around Claude Code, which it also calls a harness. This harness connects legacy analysis, business logic extraction, code generation, testing, verification and quality management. LG CNS built it because enterprise customers need more than generated code: they expect security, compliance, testing and uniform quality across thousands of APIs and screens.